**Return value of `FlexibleOrchestrator.process()`**

`FlexibleOrchestrator.process()` in the Claude Cookbook's Python orchestrator-workers recipe returns a dictionary with two keys. `analysis` holds the orchestrator's explanation of the task, and `worker_results` is a list in which each item has the keys `type`, `description` and `result`.

```python
worker_results.append(
    {
        "type": task_info["type"],
        "description": task_info["description"],
        "result": worker_content,
    }
)
# ...after the loop:
return {
    "analysis": analysis,
    "worker_results": worker_results,
}
```

The worker outputs are printed and returned separately. No final LLM call merges them.